**Why an Admin API key can't edit a federation rule**

An Admin API key is the wrong credential for modifying a workload identity federation rule through the Claude API. The call needs an OAuth access token scoped to `org:admin`, sent as a bearer token. Obtain one with `ant auth login --scope org:admin`, or have a workload identity federation rule mint it. This requirement belongs to Update Federation Rule, served at `POST /v1/organizations/federation_rules/{federation_rule_id}`. Here `$ACCESS_TOKEN` stands for that OAuth token:

```bash
-H "Authorization: Bearer $ACCESS_TOKEN"
```